**Q: I found a GitHub repo called anthropics/code-migration-kit-with-claude-code. What is it, and can I file a bug if something breaks?**

That repository is the Claude Code Migration Kit, a starter kit for running large-scale language migrations with Claude Code. It contains the prompts, templates and scripts behind the process described in the blog post "How Anthropic runs large-scale code migrations with Claude Code", and it serves as a companion to that post.

A bug report is unlikely to get a response. The README labels the repo's status as "Reference code" and says it is not actively maintained. Issues and pull requests are not monitored.